**Five MSCI research areas reachable from Claude**

Index, portfolio risk, sustainability, climate and private assets research are the five areas that MSCI says its proprietary data and analytics span when used through Claude. According to MSCI, this access is entitlement-based. The product that supplies it is the MSCI Connector, which appears in the Claude marketplace with the tagline "Data you can build on".